**Naming a type that means "user message only"**

Earlier Anthropic SDKs had one type covering all roles. The releases that target Claude API version `2026-10-21` provide a dedicated one for each: `UserMessageParam` for user turns, `AssistantMessageParam` for Claude's turns and `SystemMessageParam` for system messages. Beta code uses `BetaUserMessageParam`, `BetaAssistantMessageParam` and `BetaSystemMessageParam`. These come from dividing `MessageParam` and `BetaMessageParam`, a change that leaves the fields and values of outgoing requests as they were.